An investment-research product uses a lead agent that hands work to specialist helpers. The developer gave the lead agent a short list of approved sites and wonders whether a helper with a longer list can reach more.

It cannot. In a multiagent Claude Managed Agents session, the lead is the coordinator and the helpers are roster agents. A roster agent's `web_search` and `web_fetch` tools are bound at once by its own domain lists, by those of every agent that called it, and by the coordinator's current lists. Allow-lists (`allowed_domains`) intersect and block-lists (`blocked_domains`) union.

Suppose the coordinator's `web_fetch` allows `example.com` and `arxiv.org`, and a roster agent allows `arxiv.org` and `example.org`. The roster agent can fetch only `arxiv.org`. A host blocked by any agent on the path is blocked for it as well. A roster agent can therefore narrow access but never widen it.